Before adding anything new to Claude, a freelance translator likes to know what will actually execute on her laptop. She is looking at a shared-memory plugin and asks a simple question: does it install background code that runs on her machine?

For the Dazzer plugin in the Claude plugin marketplace, the listing answers directly: "It runs no hooks or scripts on your computer." According to that listing, what the plugin brings is a connection to Dazzer at graph.dazzer.io, where she signs in with a Dazzer account, and a set of skills holding Dazzer's rules for using the memory. The memory itself is something she and her team's AI tools read from and save to. On the publisher's own description, then, she is adding a connection and written rules, with no hooks or scripts running on her computer.